For work with the Claude API or Anthropic SDK, the Claude marketplace lists a reference skill whose subjects run from model migration, token counting and caching to agents, MCP, tool use, streaming, parameters, pricing and model IDs. Order matters in its trigger, since Claude is told to read the reference first and open the target file afterward. This skill is claude-api, included in the Document Skills plugin.